# Troubleshooting the Docker Compose server for a Claude Agent SDK agent

These entries cover the hybrid tier (1b) of the Claude Cookbook notebook "Hosting your agent", in which a Python Claude Agent SDK research agent runs behind a FastAPI server on port 8000.

**It is unclear whether the server is ready.** Query the health route before sending any prompt:

```bash
curl -s http://localhost:8000/health
```

A started container answers `{"status":"ok"}`. The notebook waits three seconds (`sleep 3`) after starting or restarting the container before it makes a request.

**Events do not show up as they are produced.** Check the curl command for `-N`. That flag disables curl's buffering, which is what lets streamed events print on arrival:

```bash
curl -N -s -X POST http://localhost:8000/sessions/demo-1/messages \
  -H 'Content-Type: application/json' \
  -d '{"prompt":"Summarize what we have discussed so far."}'
```

**The streamed `session_id` does not match the one in the URL.** This is expected. The path holds the caller's name for the conversation, such as `demo-1`, whereas the messages show a UUID that the SDK generated, such as `77597263-a169-4236-b3d4-8ec14f90fd2b`. Callers cannot choose SDK session IDs, so the server keeps a map between the two. For one conversation the UUID remains unchanged on follow-ups and after the container restarts, which makes it a quick way to confirm that the right session resumed.

**Will `docker compose restart` lose a conversation?** It does not in this setup. Compose mounts the host folder `./sessions` at `/data`, where the transcripts and the ID map are stored. The mount preserves `/data` through the restart, so the next prompt to the same session still has the earlier turns.